# Troubleshooting a Claude Plugin Across Chat, Cowork, and Claude Code

**The plugin's tools work in Claude Code but are missing in chat.**
Check whether the plugin references a local MCP server. A local server runs in Claude Code and in a Cowork session that runs on the user's computer in the desktop app, but it does not run in chat. A remote MCP server reaches every surface, which is why most plugins reference remote servers. One plugin can reference both kinds, and several of each.

**Claude never delegates to the plugin's agent in chat.**
Agents are the optional specialists that Claude can hand part of a task to. Cowork and Claude Code run them. Chat skips them unless the conversation uses the unified Claude experience.

**The connector has to be added separately and is labeled as custom.**
This happens when the MCP URL in the plugin isn't in the Claude directory. The user first adds it as a custom connector from the plugin's page, after which it carries the custom label. Team and Enterprise plans split the job: an Owner adds the connector for the organization, and each member then connects with their own account.

**A user installed both the directory connector and the plugin, but Claude shows only one set of tools.**
Nothing is missing. A plugin refers to a remote MCP server by URL, and the developer's directory connector points at that same server. With both installed, Claude sees a single set of tools.